**Call errors caused by refresh token rotation**

Unexpected call errors in a multi-session MCP Inspector load test may come from authentication. When the server rotates refresh tokens and the access token expires, two sessions refreshing simultaneously can lose a refresh, and the summary records the result as failed calls. The sessions can collide because they share one token: the extra connections opened by `--load-connections` reuse the OAuth token of the first connection rather than starting their own sign-in.